**Installing the app for single-machine setup of Claude Desktop on 3P**

Single-machine setup, which configures Claude Desktop on third-party (3P) for third-party inference on one device, begins with installing Claude Desktop from claude.com/download. Don't install it on a device where your organization has already deployed Claude Desktop. On Windows, an administrator prompt appears, and either you or an administrator must approve it. Without that approval, Claude can't run shell commands in tasks, which are where Claude works with files and tools on your device.